At a university press on Claude Enterprise, the operations director wants editors to have one set of features and the production staff another. She has been tracking who should use what in a spreadsheet, and the built-in User, Admin, Owner and Primary Owner roles don't follow department lines. Custom roles fit this need. They are available on Claude Enterprise plans only, and they control feature access at the group level. She assigns custom roles to the editors' group and to the production group, and the members are set to "Custom roles". One warning matters: members set to "Custom roles" have no default permissions. Their access is determined entirely by the custom roles assigned to their groups, so each group's custom roles must cover everything its members need.